**What a developer handoff contains: the `design-handoff` skill**

A developer handoff is the document that passes a finished design to the engineers who will build it. The design plugin in Anthropic's GitHub repository anthropics/knowledge-work-plugins includes a skill named `design-handoff`, which is a set of instructions that Claude follows to generate such a spec from a design. It is intended for the moment when a design is ready for engineering and needs a spec sheet covering layout, design tokens, component props, interaction states, responsive breakpoints, edge cases and animation details.

The skill sorts the contents of a handoff into five areas: visual specifications, interaction specifications, content specifications, edge cases and accessibility. Three of these are described here.

*Visual specifications* record how the design looks. They give exact measurements for padding, margins and widths. They reference design tokens, the named values such as `color-primary` that stand for colors, typography and spacing. They also describe responsive breakpoints with the behavior at each one, and list component variants and states.

*Interaction specifications* record how the design responds to a user. This area covers click or tap behavior and hover states. Transitions and animations belong here too, each with a duration and an easing, and so does gesture support such as swipe, pinch and long-press.

*Accessibility* has four items in the skill's list. The spec should state the focus order, the ARIA labels and roles, the keyboard interactions, and the announcements that a screen reader makes.